**Q: My "Segments Excluded" box has more text than "Segments Included". Surely Anthropic's pitch-deck skill lets the longer one drop a point or two so it fits?**

It doesn't allow one to differ from the other. The pitch-deck skill in Anthropic's financial-services repository requires boxes at the same hierarchy level to use identical font sizes, and it names that exact pair: "Segments Included" must match "Segments Excluded". The same holds for "Definition" and "Scope Rationale", and for left-column and right-column bullets. All block labels must match one another, as must all section headers. Bullets inside a single section of a slide have their own rule: they must share the same symbol, size and indent.